Finding Claude's answer in a Messages API response is done by block type, not by position, in Anthropic's ticket routing code for Python. The classifier walks the response's content blocks, skips any that aren't of type `text`, and keeps the text of the first one that is. If no such block exists, it continues with an empty string. The blocks come from `message.content`, and the chosen text lands in the variable `summary_and_intent`:

```python
summary_and_intent = next((block.text for block in message.content if block.type == "text"), "")
```